Transaction mode in PgBouncer can be used again after self-hosted Claude Managed Agents is upgraded to 0.20.0, under two conditions: PgBouncer is version 1.26 or later, and you are sure that you'll keep 0.20.0. The old release can stall behind 1.26 or later. Earlier in the process, when the servers first leave transaction mode for a direct connection or for session mode, let any restart finish and then start a session to check that the servers work.